Every quarter, payroll specialist Aiko retypes a cost column by hand, because the numbers in it were pasted in and go stale whenever a rate changes. She worries that an AI helper would hand her more fixed numbers.

Claude for Excel, a sidebar available on all paid plans, avoids that problem. When it builds a calculated column, it writes actual Excel formulas rather than static values. Aiko describes what she wants calculated, and Claude writes formulas that reference the right cells, such as those on a tab holding her assumptions. The formulas can apply conditional logic, meaning different treatment for different rows, based on job level or department. Because the column stays connected to the assumptions, a later change to a rate makes the calculations update automatically, and Aiko no longer retypes anything.